An indie game developer wants Claude to playtest a level where the character walks only while an arrow stays pressed. A single tap moves nothing far enough, so she needs a way to keep the button down for a while.

The Claude Messages API's `computer` toolset covers this with the `hold_key` action. It arrives as a `ComputerHoldKeyToolUseBlock` whose input is a `ComputerHoldKeyInput`, and it holds down a key or key combination for a specified duration.

`hold_key` uses the same key syntax as the `key` action, which presses a key or combination. That means "+" joins modifiers to a key, and names such as "Right" or "Up" apply. An input that keeps the right arrow down for two seconds is:

```json
{ "text": "Right", "duration": 2 }
```

Because the syntax is shared, her code can interpret key names the same way for both actions.